No choice of Claude model takes a reusable, versioned agent definition out of beta. A developer who defines an agent's persona and capabilities once and then reuses that definition across many sessions is working with a feature whose status is beta whichever model powers the agent. The feature in question is the agent configuration of Claude Managed Agents, and its beta label applies across the whole model lineup rather than to a subset of models.